**Annotated listing: measuring a PDF request before sending it**

A Rust program that summarizes meeting minutes wants a token count for each request ahead of the call to `claude-opus-5-6`. It uses Anthropic's beta Rust SDK, the `anthropic` crate. The lines below sit inside an async function that returns `anthropic::Result<()>`, and `bytes` holds the raw contents of the PDF.

```rust
let client = Client::from_env()?;

let params = MessageCreateParams::new(
    "claude-opus-5-6",
    [MessageParam::user([
        DocumentBlockParam::from_pdf_bytes(bytes).into(),
        ContentBlockParam::text("List the decisions in these minutes."),
    ])],
    16000, // max_tokens
);

let count = client
    .messages()
    .count_tokens(MessageCountTokensParams::from(&params))
    .await?;

let message = client.messages().create(&params).await?;
println!("{}", message.text());
```

*The client.* `Client::from_env()` fills the role of a zero-argument client. A program that holds the key itself calls `Client::new(key)`. Either way, construct one client and clone it wherever another handle is needed.

*The request.* `MessageCreateParams` lives in `anthropic::types::messages`, as does `MessageParam`. Its `new` takes three arguments in order: model, messages and `max_tokens`.

*The document.* No base64 step appears, because the SDK performs the encoding. Had the minutes been a PNG scan, `ImageBlockParam::from_bytes(bytes, Base64ImageSourceMediaType::Png).into()` would occupy the same position in the array, beside the text block.

*The count.* `MessageCountTokensParams::from(&params)` derives the counting request from the one already assembled, so the model and messages are written only once. The same `params` value then goes to `create`, and `message.text()` returns the reply's text.